Whether a failed write to a Claude organization's IP allowlist took effect depends on how it failed. If the beta Admin API refused the request, the list is untouched. In three other situations a previous attempt may have gone through: a timeout, an automatic retry, and a 503 status. Pause for a few seconds and check the stored list with `GET /v1/organizations/ip_allowlist` before resending. Should the write turn out to have been saved, sending it again has no effect as long as no other change happened in between.